**What a subagent does after an `auto` denial (Claude Managed Agents)**

*"Say the server refuses one of my worker agent's tool calls under `auto`. Does the worker halt? Do I need restart logic for it?"*

It doesn't halt, so the denial alone calls for no restart. In a Claude Managed Agents (beta) multiagent session, when the server denies a subagent's tool call under the `auto` tool permission, an error tool result is recorded and the subagent keeps running.

That record lives only on the subagent's own thread stream, next to the event for the denied call. It is not cross-posted to the primary thread, so a client watching just the primary thread gets no sign of it. If you want a worker stopped after a denial, send a `user.interrupt` with that thread's `session_thread_id`.